An online course platform's Java tutor bot lost its memory of Claude's replies after someone started resetting the output limit on every pass of the loop. The same conversation keeps going out, and the quiz lookup results never join it.

The bot uses the Claude Java SDK's tool runner, the beta helper that manages the tool-calling loop. `runner.params()` reads the current parameters, and `runner.setNextParams()` replaces them for the next iteration:

```java
runner.setNextParams(runner.params().toBuilder()
    .maxTokens(2048)
    .build());
```

Calling `setNextParams()` inside the loop also makes the runner skip its automatic append. The message it just yielded is discarded, and the next iteration sends the new parameters unchanged. That suits a deliberate retry of a turn, but it throws away good turns when done every time. The fix is to make the call conditional, so that normal turns are appended automatically and the loop can exit when no tool calls remain.